**Prompt Review: Asking Claude for a Discovery Memo**

An associate has uploaded about 40 discovery documents from a contract dispute to Claude and drafted this request:

> Write up what these documents show about the vendor's delays.

**Comment 1: the register is unspecified.** Nothing here tells Claude how formal the result should be, and without that direction its output may default to more casual formatting. The phrase "professional legal memo with clear sections" works as a cue: Claude answers it with appropriate formality, proper section headings and citation style.

**Comment 2: the audience and appearance are missing.** A prompt can control visual styling as well as content. It can ask for formatting suitable for sharing with co-counsel, and it can replace Claude's default styling with choices about typography, spacing and color.

**Revised wording:**

> Generate a professional legal memo with clear sections, proper citations to source documents, and formatting suitable for sharing with co-counsel. Opt for elevated, elegant typography, tight spacing, and muted color instead of using your default styling.

**Comment 3: what to expect back.** A memo request of this kind yields a comprehensive legal analysis in .docx format, divided into sections and citing the discovery documents. The associate must verify the cited document numbers, dates and quotes before any of the content reaches a filing.

**Comment 4: when the work leaves the firm.** For court filings or client deliverables, state the level of formality required, or give Claude template documents from the firm.